**Q: A grep for `.parse()` and `.text` turns up hundreds of hits in our repo. How do I work out which belong to the raw-response change in the `anthropic` Python SDK 1.x?**

Start from the other end. Search for `.with_raw_response.` calls, since only values that originate there are affected, then follow each result forward. It may be stored in a variable, returned from a helper or supplied by a test fixture, so the read that needs editing can sit far from the call.

Every other hit stays untouched. A `.parse()` or `.text` on an unrelated object is outside this change. For example, `block.text` on a message's text block is still a plain attribute.

While adding `await` to body reads on async clients, check for double awaits: a body read must be awaited once only.